**Q: I cloned commerce-agents next to my project. Can my scaffolded Python agent just depend on it through an editable install?**

No. The commerce-builder plugin's `/scaffold-commerce-agent` command says never to use an editable path. In the project's virtualenv, running this from the root of the `anthropics/commerce-agents` repository installs its seven packages and their pinned dependencies:

```bash
pip install -r requirements.txt
```

Your project's own `requirements.txt` then pins `commerce-common` and the role's `core` and runtime directories at the recorded ref, meaning the tag or commit noted in the plan. Each line has this form:

```
git+https://github.com/anthropics/commerce-agents@<ref>#subdirectory=<PACKAGE_DIR>
```

The permitted alternative is to vendor those packages into the project.